Two sets of leak instructions seem to fit, and the office manager of a surveying firm can't pick. The firm connected Claude to its site records during an early trial, and a secret from that setup may have been copied.

The firm has a research preview MCP tunnel in claude.ai. For these tunnels, the banner or token on the tunnel's page decides the response, and the **Beta** badge doesn't. A banner reading "This is a beta tunnel" leads to one set of steps, and a **Beta token** leads to another.

An organization without access to MCP tunnels sees a **Tunnel token** instead of a banner or **Beta token**. What the manager can do with that token settles the choice:

- If its value can be shown, follow the steps for "This is a beta tunnel."
- If it can only be rotated, follow the steps for a **Beta token**.